**Q: So the coverage checks turn up holes in my eval. What does Claude do next, and when do new tasks actually go in?**

In the baseline step of Anthropic's single-agent-loop-kit skill, a gap is a chain of agents with no task, a likely break with no task, or a task that does not grade the end of its chain. For each gap, Claude writes a task, or has `/claude-api build-eval` extend the set, and lists it in `PLAN.md`. The tasks are not added yet. They go into the check-in that follows the baseline, and once the person agrees, Claude runs them on the unchanged system so that each has a baseline row before anything changes.